**`budget_tokens`: two symptoms**

`budget_tokens` is the fixed thinking budget of extended thinking, a deprecated Claude API setting, and it explains two separate problems.

- Cache hits drop to zero: the value changed during the conversation. It is part of the cached prompt, so a new number makes cached messages miss. Hold it constant for the whole conversation.
- Thinking stays the same when effort changes: with extended thinking, the budget sets thinking depth, so change the budget instead.